/review is a skill that ships with the Commercial Legal plugin for Claude Cowork. It reviews a vendor agreement, a non-disclosure agreement (NDA) or a SaaS subscription against your playbook, the document that holds your team's standard contract positions. For NDAs, the skill comes already structured to screen the document and sort it green, yellow or red, which splits standard paper from the exceptions. It is meant as a starting point that a team can customize with its own practices.